A hotel pricing dashboard should light a small badge whenever its agent turns to a stronger model for guidance. The developer wired the badge to tool calls, then to outgoing messages between threads, and it stayed dark both times.

Claude Managed Agents (beta) calls that stronger model the advisor, and a consultation emits no `agent.tool_use` event and no `agent.thread_message_sent` event. The marker to match is the reserved name `anthropic.advisor`, which appears in a different field depending on the event:

- On thread lifecycle events, such as `session.thread_created` and `session.thread_status_running`, it is in `agent_name`.
- On `agent.thread_message_received`, the event that delivers the advice to the primary thread, it is in `from_agent_name`.

The badge can switch on when `session.thread_created` arrives with `agent_name` equal to `anthropic.advisor`. A separate "advice received" indicator should follow the delivery event, checking `from_agent_name`.